Because no human typed it, a developer at a kitesurfing school assumed that a weather reading belonged on Claude's side of the conversation. Her draft lesson planner appends the reading to the same turn in which Claude asked for it.

Tool use in the Claude Messages API separates the two. Claude's call, the `tool_use` block, sits in an `assistant` message. The caller's answer, the `tool_result` block, goes in the `user` message that follows. Each block is an item in its message's `content` array:

```json
{"role": "assistant", "content": [
  {"type": "tool_use", "id": "toolu_abc123", "name": "get_weather", "input": {"location": "Paris"}}
]},
{"role": "user", "content": [
  {"type": "tool_result", "tool_use_id": "toolu_abc123", "content": "72°F and sunny"}
]}
```

Two levels use the word `content`. The message's is an array, while the one inside `tool_result` can be a plain string like `"72°F and sunny"`.